**Q: Which Zoom Scheduler endpoints return analytics and routing form responses?**

Each has one GET operation in the Zoom Scheduler API, according to the endpoint inventory in the partner-built Zoom plugin for Claude:

```
GET /scheduler/analytics
GET /scheduler/routing/forms/{formId}/response/{responseId}
```

Analytics are reported by the first call, whose operation ID is `report_analytics` and whose tag is analytics. The second call fetches a routing form response and takes two path parameters, `formId` for the form and `responseId` for the response. It sits under the Routing Forms tag with the operation ID `Getroutingresponse`, which is written with a capital G and no underscores, unlike the lowercase, underscored `report_analytics`. The word `response` in that path is singular.